A Claude Code session started with `--permission-prompts none` can't show permission prompts. On v2.1.307 through v2.1.311, a prompt in such a session that had no category (one whose check no `category` value names) was recorded by the OpenTelemetry `claude_code.safety_event` under the category `"permission_mode"`. The same value applied when the check came from `dontAsk` or plan mode. Read `reason_code` and `reason_type` on the event to learn more about the cause. Versions from v2.1.312 onward no longer send this event, and refused calls are found through `tool_decision`.